### Is there a hidden ceiling on reasoning at `max` effort?

*I'm about to hand Claude a nasty concurrency bug at `max` effort. I assume that the level comes with its own cap on thinking length.*

It has no such cap. With adaptive thinking on the Claude API (`thinking` set to `{"type": "adaptive"}`), the `max` effort level puts no limit on the length of thinking apart from the request's `max_tokens`. It is the level at which Claude thinks the most readily and the most deeply, and adaptive thinking has you set no separate token budget. The value that you give `max_tokens` is therefore the bound, so leave room in it: at `high` effort and higher, Claude is more likely to use all of it. Even at `max`, a thinking block isn't guaranteed.